Every Friday, the chief of staff at a logistics firm sends the leadership team a short note on whether marketing and sales moved up or down. Collecting the numbers from ad accounts and sales records takes most of his morning.

A command in the Windsor.ai for CRM & Pipeline plugin, listed in the Claude marketplace, gives that comparison:

```
/weekly-marketing-sales-summary
```

It sets the last 7 days against the 7 days before. The comparison covers five measures: ad spend, leads, new deals, won deals and won revenue. Spending and sales results appear in the same summary, so he can report, for instance, whether a change in ad spend came in the same week as a change in leads or won revenue.